**Eight methods for Zoom Virtual Agent web integrations**

Eight methods are listed for working with Zoom Virtual Agent in a web page. Two are wait methods, `waitForInit()` and `waitForReady()`. Four share names with lifecycle control calls: `close()`, `endChat()`, `hide()` and `show()`. The other two are `updateUserContext()`, which refreshes user variables, and `ChangeCampaign(id, channel?)`. Together they make up the "Method Surface" in the virtual-agent skill of the Zoom plugin, a Claude plugin for planning, building and debugging Zoom integrations.